`OLD` and `NEW` are the shell variables that hold the two Compose project names during a no-gap change to a Claude Enterprise MCP tunnel on Docker Compose. `OLD` is read from `docker compose config`, and `NEW` is `mcp-tunnel-` followed by the output of `date +%s`. Step 2 sets both and starts only the proxy of the second project:

```bash
OLD=$(docker compose config | sed -n 's/^name: //p'); NEW=mcp-tunnel-$(date +%s)
docker compose -p "$NEW" up -d mcp-proxy && sleep 5 && docker compose -p "$NEW" logs mcp-proxy
```

Go on only when the printed log contains `mcp-proxy listening`. If the line is missing, remove the new project with `docker compose -p "${NEW:?}" down` and undo or correct the edit immediately.